## Timeline of one memory directory in a self-hosted Managed Agents session

Follow a single memory store, named "User Preferences", through one Claude Managed Agents session on an environment created with `config: {"type": "self_hosted"}`. Tools run on your infrastructure there, and the Python, TypeScript or Go SDK worker, `EnvironmentWorker`, keeps a working copy of the store on disk. The `ant` CLI worker and the C#, Java, PHP, Ruby and Rust SDKs don't mount stores, and the feature is unavailable on Claude Platform on AWS and Claude Models on Google Cloud (Anthropic managed).

**Claim.** The worker picks up a work item and finds that its session has the store attached. It creates `/mnt/memory/user-preferences/` and downloads the contents, authenticating with the per-session `secret` carried by that work item. No field chooses this location. It comes from the store's name, a cloud session would use the same path, and the session's system prompt describes it to the agent.

**First tool call.** The directory is now in the file tools' `allowed_roots`; had the store been attached with `access: "read_only"`, it would be added to `read_only_roots`. The agent works on memories with plain `read`, `write`, `edit`, `glob` and `grep`, and the event stream records these as ordinary tool events.

**Mid-session.** Following tool calls, the worker reconciles in both directions, at most once per sync interval (15 s by default). Remote edits land on disk and the agent's edits go up. A second running self-hosted session sees a change only after both sides have synced, typically well under a minute. Cloud sessions see one another's changes almost immediately.

**Normal end.** The worker performs a final sync, flushes pending uploads for up to 30 s, and deletes `/mnt/memory/user-preferences/`.